Four loose files sit on the desktop of a developer at a car rental company: general directions for handling PDF agreements, a walkthrough for completing form fields, a long library reference and a Python helper. He wants to hand them to his counter assistant on `claude-fable-5` as one unit and needs a folder structure.

They map directly onto a sample Agent Skill layout. A Skill is a directory that Claude navigates with bash:

```text
pdf-processing/
  SKILL.md
  FORMS.md
  REFERENCE.md
  scripts/
    fill_form.py
```

`SKILL.md` carries the main instructions, so his general directions go there. `FORMS.md` is the form-filling guide, `REFERENCE.md` is the detailed API reference, and the utility script lives at `scripts/fill_form.py`. The main file loads when the Skill is triggered. The other three are accessed only when referenced, and the script contributes only its output to context. He can upload the custom Skill through the Skills API.